**Administering the Claude apps gateway: additions in Claude Code 2.1.316 and 2.1.317**

The Claude apps gateway has an admin API, policies that are matched to developers, and upstreams (the providers it sends requests to, such as Amazon Bedrock). Two consecutive Claude Code releases extended all three areas.

Policy matching gained a new mode in 2.1.316. With `managed.policy_mode: layered`, every policy that matches a developer applies, not only the first. Order still matters, because each matching policy is merged over the ones listed below it.

Spending control also grew in 2.1.316. A pooled group budget is one monthly budget that the members of a group share. It sits on top of each member's own limit, and an administrator sets it with `pooled_budget` on the spend limits admin API.

For Bedrock upstreams, the same release added `guardrail.input_tagging`. An Amazon Bedrock guardrail's prompt attacks filter needs prompts wrapped in input tags, and this setting does the wrapping. The value `all_messages_and_system` tags the system prompt as well.

Version 2.1.317 then added a way to look backward at spend. The admin API's cost report covers a date range and can be read in total, per developer, per day or per IdP (identity provider) group:

```
GET /v1/organizations/analytics/cost
```

The report groups by a daily record of each developer's IdP groups, which was added in the same release. Gateways with `admin:` set keep that record for the period given by `admin.identity_retention_days`.